A wedding-venue app has its agent ask for approval before certain tool calls go ahead. The first time one comes up, the session goes quiet, and the developer's script sits on the open stream waiting for something to happen.

On a self-hosted Claude Managed Agents server, a `session.status_idle` event whose `stop_reason.type` is `requires_action` means that the session has paused for a tool call. What ends the pause depends on the call. For a request to confirm a tool call, as here, or for a custom tool call, only the developer's own code can answer. A script that merely reads events will leave the session paused, so this app needs code that responds.

The same stop reason can also appear when no worker takes a call such as `bash` for about 3 minutes. In that case the code has nothing to answer.